EDEN by Basecamp Research is a connector listed in the Claude marketplace. It lets Claude work with EDEN, the biological foundation model built by Basecamp Research, on two tasks aimed at drug-resistant pathogens: designing antibiotics and prioritising vaccine targets. The listing summarises it this way: "Design antibiotics and prioritise vaccine targets against drug-resistant pathogens using EDEN, Basecamp Research's biological foundation model". The connector carries an explicit condition, which is that it is for research use only.